**Q: What should I have ready before starting the Risk Assessment and Assumption Analysis step in the bio-research plugin?**

Prepare three things. That reference, Skill 2 of the scientific-problem-selection skill in Anthropic's bio-research plugin, instructs Claude to open with Phase 1, Extract Project Assumptions, by asking you for:

1. The project summary from Skill 1
2. Project timeline expectations
3. What concerns you most about the project

Skill 1 is the earlier step that yields the Problem Ideation Document, and the summary covers the biological question, the technical approach and what is novel about it. From those answers, Claude and the user build the risk assessment together.